`claude-3-opus-20240229` is the model ID of Claude Opus 3, which Anthropic retired on January 5, 2026. Since retirement, all requests to this model return an error. Anthropic recommended upgrading to Claude Opus 4.5, which offered significantly improved intelligence at a third of the cost. There was one exception path: researchers could request ongoing access to Claude Opus 3 on the API through the External Researcher Access Program.